A solo practitioner represents small online creators. One client found her photographs copied on another site, a second received a notice demanding removal of his video, and a third had content pulled and wants to contest it.

A single agent in Anthropic's Claude for Legal repository covers all three positions. DMCA Takedown, in the `ip-legal` plugin, drafts a takedown, triages a takedown that was received, or drafts a §512(g) counter-notice. One command starts it:

```
/ip-legal:takedown
```

For the photographer, the lawyer asks for a takedown draft. For the video client, he uses the triage of the received notice. For the third client, he asks for the counter-notice. Each output is a draft for attorney review, not legal advice, and he takes professional responsibility for whatever he sends.